**Text editor tool versions in the Anthropic Java SDK**

`text_editor_20250429` and `text_editor_20250728` are two dated versions of the text editor tool that the Anthropic Java SDK added in separate releases. The first came with 2.1.0 on 2025-06-11, a release that also added support for `fine-grained-tool-streaming-2025-05-14`. The second came with 2.3.0 on 2025-08-05.